**Connectors: setting up an OAuth MCP server in the Claude app**

Connectors, in the Claude app's organization settings, is where a company enters the URL of an MCP server that uses OAuth, the standard that lets each person sign in with their own account. After that step, each member finds the MCP server in their own list of connectors and clicks **Connect**. The button opens the company's usual sign-in page. Once the member has signed in, Claude can act in that person's name, for example by booking a meeting room for them.